Asked to compare conditions in three cities, Claude replies with three tool requests at once, and a hobbyist's Ruby weather bot answers only the first. The Ruby client in the Model Context Protocol (MCP) tutorial "Build an MCP client" (docs version 2026-07-28) shows the fix. Inside a loop of up to `MAX_TOOL_TURNS` (10) rounds, it runs every tool call in each response and sends all of that turn's `tool_result` blocks in a single user message. Each block carries the `tool_use_id` of the request it answers and an `is_error` flag, since every `tool_use` needs a matching `tool_result`.

```ruby
tool_results = tool_uses.map do |tool_use|
  result = @mcp_client.call_tool(name: tool_use.name, arguments: tool_use.input)
  # result_text and is_error are extracted from result here
  { type: "tool_result", tool_use_id: tool_use.id, content: result_text, is_error: is_error }
end

messages << { role: "assistant", content: assistant_content(response) }
messages << { role: "user", content: tool_results }
```

The helper `assistant_content` converts Claude's response back into request parameters.